Combining several PDFs into a single file, cutting one apart at exact page ranges or at regular intervals, and turning or resequencing pages are all tasks that Claude Desktop can hand to a local plugin. A full page plan can also be applied in one pass. The tool names `merge_pdfs`, `split_pdf` and `rotate_pdf_pages` correspond to this work, and they come from PDF Tools in the Claude marketplace.